To find the workspaces tied to a handful of customers, Hana's PHP script downloads every workspace in the organization and discards most of them in a loop.

Anthropic PHP SDK version 1.18.0, released on 2026-12-07, added a `user_profile_ids` filter to list workspaces. Hana can pass the user profile IDs that she cares about and drop the loop.

The upgrade carries other additions that her admin tooling may touch. Version 1.18.0 added `plugin_id` to organization skills analytics, the `storage_capacity_reached` error code on workspaces, and typed errors for the eligibility list methods that arrived with beta user profiles in the same release. As a performance improvement, it also stopped the client from running PHP autoloaders on built-in type names.